Anthropic's Verification Portal, at portal.anthropic.com, connects a Google Cloud project to an Anthropic organization for a platform offering Enterprise Frontier Safeguards (EFS, beta) on Claude models on Google Cloud (Google managed). Look at which organization you're signed in to before starting, as you can't unlink a project yourself. Then open **Linked accounts**, click **Link account**, choose **Google Cloud** and type the project ID. The portal displays gcloud commands for you to run, after which you click **I've granted access**. To finish, select **Customer use** and click **Verify**.